**A report meets a component type it has never seen**

A dashboard built on the Plugins API for Claude Enterprise may one day receive a component type that did not exist when it was written. The right behavior is to handle the value as an ordinary unknown string and keep going. New values can appear without a fixed schedule in error codes, scan fields, `reach`, and marketplace `source` as well, which is why unrecognized values must never make the client fail.